Every 5 minutes is one example cadence for polling Security posture activities in Anthropic's Compliance API; the right frequency is whatever your alerts need. Each run starts without a cursor and sends this query to `GET /v1/compliance/activities`:

```text
activity_types[]=org_security_control_attestation_updated&created_at.gte={now - 4 hours}&order=asc&limit=5000
```

For each activity in `data`, the run stores it only if its `id` is absent from the stored IDs, then adds the `id` to them. A false `has_more` finishes the run. If more pages remain, the same query goes out again with the page's `last_id` as the value of `after_id`.